An inquiry reaches a two-person catering business from an address that doesn't reveal the sender, with no sign-off and no meeting invite. The owner, Tom, asks what will end up in the name boxes of the new customer record.

If the `crm-autopilot` skill from Anthropic's Small Business plugin creates the HubSpot contact, those boxes stay empty. Its reference file, `hubspot-fields.md`, says `firstname` and `lastname` are set from an email signature or a calendar invite if one is available, and left blank if the name is unknown.

The `company` property has its own sources: the skill sets it from the email signature domain or the calendar organization, if available. Had Tom's prospect signed the message or sent an invite, the skill could have taken the first and last name from there. With neither, the contact gets its `email` value, which is always set on creation, and no name.